**Q: I've led a few migrations, and my instinct is to leave the core business systems alone at first and practice on something less important. Does Anthropic's modernization guidance agree?**

It does. Anthropic's Code Modernization Playbook suggests that development teams might begin by refactoring non-critical modules or by migrating systems that have fewer dependencies, in order to build confidence and experience. This iterative approach lets an organization learn and refine its modernization practices before tackling core business systems. The playbook adds an organizational reason too: success in early projects builds support within the organization and provides concrete examples of delivered value that justify larger investments.